At a logistics company, Fatima clones a repository whose settings let Claude Code's sandboxed commands read a sample-data folder outside the project. It works for a contractor on his own machine and fails on hers, though the files are identical.

The repository's rule is an entry in `sandbox.filesystem.allowRead`, which re-opens reading for specific paths. Claude Code can exclude a repository's `allowRead` entries because of stricter settings elsewhere, so Fatima has two places to check.

One is the managed settings her organization deploys, or settings passed with the `--settings` flag. If these include certain keys or a read deny, such as a `sandbox.filesystem.denyRead` entry, the repository's entries can be left out.

The other is her user settings, `~/.claude/settings.json`. If a `sandbox.filesystem.ask` entry there (a path that needs her approval) blocks reads, Claude Code excludes some repository entries, such as those at or inside the blocked path.